**Emoji shortcodes in Claude Code**

Emoji shortcodes are colon-prefixed names that Claude Code's prompt input turns into emoji. A complete one, such as `:heart:`, becomes ❤️ the moment you type the closing `:`. A partial one works too: `:` followed by at least two characters of a name, for example `:hea`, opens a suggestion popup, and `Tab` or `Enter` inserts whichever emoji is highlighted. The shortcode has to begin the input or come after a space, which means a colon inside a word or a URL doesn't open suggestions.